**When does an archived operator need Anthropic support?**

*I thought that an admin could always fix this by picking another service account in the Console. Is there a case where self-service doesn't work?*

There is one. A Linked billing (beta) app has an operator service account, which bills your linked customers, and a default workspace, where requests with customers' own access tokens run. If only the service account is archived, you can select a replacement on the app's **Client authentication** tab.

If the default workspace is archived as well, the Claude Console can't select a new service account. In that case, contact [Anthropic support](https://support.claude.com/en/articles/9015913-how-to-get-support). Until the app has a new operator service account, nothing can bill as the app and `auth.claude.com` refuses every code exchange.